Five helper agents plan each conference in an event-planning app: one books venues, another compares caterers, and so on. Afraid of missing a request for approval, the developer opens a separate connection to every helper and merges the results.

Those extra connections aren't needed for that purpose. In Claude Managed Agents (beta, header `managed-agents-2026-04-01`), each agent of a multiagent session works in its own session thread, and the session-level event stream is called the primary thread. When a subagent needs something from the client, such as permission to run a tool call or the result of a custom tool, the server cross-posts the event to the primary thread. Its `session_thread_id` field identifies the thread that the event came from.

One connection therefore catches these requests:

```
/v1/sessions/{session_id}/events/stream
```

Individual thread streams remain useful for examining one agent's reasoning and tool calls.